While reviewing a pull request for a travel-booking agent that operates a browser, a tech lead sees a new reminder that is meant to last for only one step. The entry has `"role": "system"` and `"clear_at": "next_user_message"`, but the request that sends it to Claude Fable 5.1 was left untouched.

Something is missing. That entry is a turn-scoped system message, a system instruction in `messages` that the Claude API clears once a later user message exists. Turn-scoped system messages are in beta, and they require the beta header `mid-conversation-system-clear-at-2026-08-21`. With the Python SDK, the value goes in the `betas` list of the call to `client.beta.messages.create`:

```python
betas=["mid-conversation-system-clear-at-2026-08-21"]
```

The tech lead asks for that argument on the requests whose `messages` array carries such entries.